**Dev containers for Claude Code**

A dev container is a Docker container that VS Code or a compatible editor manages. Used as a sandbox for Claude Code, it runs Claude Code inside the container with your project mounted in, so the full development environment is isolated. To define your own, add a `.devcontainer/` directory to your repository. The approach requires Docker and takes medium setup effort. A session that can write to the mounted project directory can still change the code in it.